Comparing notes over lunch, two developers of a ski-resort trip planner find a puzzle. One was shown a Google approval prompt when she opened the Claude Console, and the other never saw one. He worries that he skipped a step, and that their Python backend may also be missing an approval.

Neither worry applies in Claude Models on Google Cloud (Anthropic managed). The prompt is Google's consent screen, and it concerns the Claude Console alone. API and SDK calls made from a team's own code aren't subject to it, so the backend has nothing to approve. Its access depends on an IAM role such as `roles/claude.user` granted on the project.

The difference between the two colleagues comes from how they sign in. He uses Workforce Identity Federation, and people who sign in that way don't get the consent screen.